**Getting a 400 from `GET /v1/organizations/rbac_roles/{rbac_role_id}`. Which error codes could be behind it?**

The Claude API's Get RBAC Role endpoint has two specific codes that come with HTTP status 400: `organization_type_not_supported` and `parent_organization_required`. Since the status is the same for both, read `error.details.error_code` in the response body to see which one you received.

While debugging, check your organization too, because the RBAC Roles API, a beta API that includes this endpoint, is available to Claude Enterprise organizations only. The endpoint can also return the Claude API's general HTTP errors, so these two codes are not the only failures your code may see.